The lead developer of a warehouse inventory assistant can call the API from code, but she also wants to use the web interface, starting from the AWS Console where she already works. An administrator is unsure which permission to add and which resource to name.

The IAM action is `aws-external-anthropic:AssumeConsole`. It authorizes a principal to open the Claude Console for its Claude Platform on AWS organization through the AWS Console federation flow. Sign-in starts from the Claude Platform on AWS service page in the AWS Console.

`AssumeConsole` maps to no API route and does not bind to a workspace ARN, so the granting statement needs `Resource: "*"`. The resulting Claude Console session covers the whole organization, so the administrator should first confirm that she may see and act on all of it.